**I'm writing the switch statement over stop reasons for my agent loop. Is there a case specific to strict tools that I should cover, and what belongs in it?**

Add a branch for `schema_enforcement_failed`. Strict tools are those defined with `strict: true`, which holds their inputs to your JSON Schema. A call can still fail to match that schema, or can name a client tool absent from the request. On models later than Claude 5.5, the Claude API may then return fewer calls with no error, and in rare cases it stops with `schema_enforcement_failed`. That branch should throw the whole response away and execute none of its tool calls, including any that look well formed. The schema guarantee covers only responses whose stop reason is `tool_use`.